Monte Carlo's MCP server, listed in the Claude marketplace under "Data & AI observability", offers three use-case tools and one dashboard tool. MCP stands for Model Context Protocol. The use-case tools are:

```
getUseCases
getUseCaseTableSummary
getUseCaseTables
```

The dashboard tool is `createCustomDashboardWidget`, which is named for creating a custom widget on a dashboard and follows the three use-case tools in the listing.